**Printing only the final answer of an agent run**

To show just the final answer from a run of the Claude Agent SDK for TypeScript, code checks two fields on each message: `message.type` must be `'result'` and `message.subtype` must be `'success'`. The answer is then in `message.result`. The S3, Redis and Postgres session-store examples all apply this check while iterating over `query()` from `@anthropic-ai/claude-agent-sdk`, with their transcript store given as `sessionStore`:

```typescript
for await (const message of query({ prompt: 'Hello!', options: { sessionStore: store } })) {
  if (message.type === 'result' && message.subtype === 'success') {
    console.log(message.result)
  }
}
```